An IT technician looks after lab machines that have native installs of Claude Code. He assumes that when a release channel steps back to an older build, the machines follow it down, and he has been relying on that as his rollback plan.

That plan has a limit. Claude Code 2.1.353 (December 18, 2026) changed native installs so that, from January 6, 2027, they stay on their version when a release channel moves back to a release earlier than 2.1.353. The machines keep what they have and don't follow the channel to such a release.

The older release can still be installed on request. The technician names it explicitly on each machine that needs it:

```bash
claude install <version>
```

Running `claude --version` afterward shows which version is installed.